**Decision guide: five questions before building analytics agents with Claude**

Anthropic's data team shared its self-service analytics practices in June 2026 and cautioned that not all of them suit every data team. It recommends aligning with the organization on five questions.

**1. How important is a correct answer today versus in the future?** The team says it often sees companies build a significant amount of infrastructure around current model shortfalls that become moot once models improve. Knowing where models fall short and waiting for improvements to fill the gap carries significantly less overhead in its view, but may not fit a company's risk tolerance.

**2. How will business complexity change over time?** Some of the processes may be overkill if, for example, a company produces little data, has only a few consumers of the output, or has a data model likely to remain simple.

**3. How technical is the audience?** A system built for data scientists who can recognize an incorrect answer may tolerate more errors than one serving people unfamiliar with the underlying data model.

**4. How much will the company spend for improved accuracy?** Adversarial review gives a measure of the tradeoff. It is a Claude skill that aggressively challenges all underlying assumptions on a potential final answer. Within Anthropic's eval set it increased accuracy by 6%, at a cost of 32% more tokens and 72% higher latency.

**5. What is the comfort level around access controls and internal data privacy?** According to the team, agents are often significantly more performant the more context they have, yet broad data access cuts against most companies' governance posture. The answer determines whether a company builds one agent or many scoped ones.